A furniture importer is skeptical of time-saving claims and wants to hear what other owners report before trying anything.

The testimonials on Anthropic's Claude for small business page give customers' own figures. One customer said, "We got about $180,000 back in shipping overcharges." Another said of Cowork, "It's saving me over 21 hours a week." A third said, "What used to take me 120 hours now takes me five minutes with Claude Code." A fourth said that dashboards that would take weeks or months can now be built in a day or two. A testimonial from Chief of Minds said that work which used to take its team two days is now turned around in hours, with the same quality its partners expect. Each figure is one customer's claim about its own business.